The recent-payment check in invoice-chase, a skill in Anthropic's Small Business plugin, looks for payments before a reminder is drafted. Its window is 14 days for every source except PayPal. PayPal is queried over 7 days, or 3 days on a rate-limit retry, because wider windows trigger its 429 errors. The skill tells Claude to say in the summary when PayPal ran on the short window.